**The Claude for Outlook model menu appears, but the selected model fails**

The model menu in Claude for Outlook can be visible while the selected model fails. This occurs on Foundry direct (a direct Microsoft Foundry connection) and on LLM gateways with `gateway_api_format: anthropic`. The 400, 401, 403, and 404 errors start as they do when the menu is missing, but without the Learn more link or the added sentence about needing Opus 4.7 or later, or Sonnet 5 or later. With more than one model in the menu, the 404 error ends with "or choose another in the model menu." Select a different model there.